**Q: I'm new to Claude Tag. If I message Claude privately in Slack instead of tagging it in a channel, is that conversation stored at all?**

Yes. Claude Tag, which puts Claude in your Slack workspace, stores a direct-message conversation the same way it stores a channel thread. Anthropic keeps it as a session with a transcript, meaning the record of what Claude was shown, said, and did there. The notes Claude keeps for that particular conversation are stored together with it.

The greeting counts too. When you first open a direct message with Claude, it writes a welcome that suggests channels based on your recent public-channel activity. That welcome runs as a short session, and it is stored like any other session.